Marta runs legal operations at a logistics company and is rolling out several claude-for-legal plugins. She wants to know which setup answers get reused across plugins and which ones each plugin asks for separately.

The cold-start-interview skill, which runs setup for the `ip-legal` intellectual property plugin, draws that line. Nine items belong in the shared company profile, a file at `~/.claude/plugins/config/claude-for-legal/company-profile.md`: practice setting, company name, industry, what the company sells, size, jurisdictions, regulators, risk appetite and escalation names. The skill says these should not be asked again once the profile exists.

Questions about how a particular practice works stay with each plugin. The skill's examples are playbook positions, review framework, house style and supervision model. Marta can therefore expect a user to describe the company once and to answer the practice-specific questions in each plugin's own interview.